**My read shows two empty lists. Can I close the "remove all repo access" ticket?**

*I cleared write and read-only repositories on a Claude Tag Bundle, and Get Bundle Repositories confirms it.*

Check claude.ai first. In the Claude Tag API (beta, Claude Enterprise organizations only), reads omit four kinds of access, and a Bundle keeps them after both lists are cleared:

* repositories of a personal account
* a GitHub Enterprise host on a port other than 443, or one set up twice
* a GitHub organization that was disconnected
* a repository that the GitHub App stopped reaching

Those grants have to be changed in claude.ai. There is a single exception: adding an `owner/*` entry drops access to the repositories that the GitHub App stopped reaching in that GitHub organization.